**Q: I keep hearing that Claude Code can coordinate a whole lot of subagents on one job. What's that called, and has Anthropic written up how its own people use it?**

The feature is called dynamic workflows. In Claude Code, dynamic workflows are used to orchestrate many subagents at once. The Claude Code team has described how it uses them in a blog post titled "A harness for every task", available at https://claude.com/blog/a-harness-for-every-task-dynamic-workflows-in-claude-code. The post is a good next read once you have Claude Code installed and want to see many-subagent orchestration as the team that builds the product practices it.